**Q: Long-running task came back wrong. What now?**

A: Thariq Shihipar of Anthropic addresses this in "A field guide to Claude Fable 5: Finding your unknowns" (July 6, 2026). His view is that when a long-horizon task comes back wrong, you likely need to spend more time on one of two things. One is defining your unknowns, his term for the difference between what you gave Claude in prompts, skills and context and what the real work demands. The other is creating an implementation plan that allows you and Claude to adapt through those unknowns.